**What is SEP-2207 in the Model Context Protocol, and can I build straight from it?**

SEP-2207, titled "OIDC-Flavored Refresh Token Guidance," is a Standards Track proposal for the Model Context Protocol (MCP), created on 2026-02-04, that has reached Final status. It tells MCP implementations how to approach issuing and requesting refresh tokens, with particular attention to Authorization Servers that support the `offline_access` scope. Be careful about treating it as your spec, though. The proposal is kept as a historical record of the design as it was accepted, and protocol changes made after finalization do not appear in it. For binding requirements, go to the current MCP specification and its changelog.